**On a Claude model that strips old thinking, what exactly does the second turn's input contain?**

It holds the system prompt, the first user message, Claude's text response and the new user message. The first turn's thinking block was generated during the output phase but is not carried forward as input. You can pass the block back unchanged, because the Claude API removes it itself, which preserves token capacity for conversation content. This applies to Opus models before Claude Opus 4.5, Sonnet models before Claude Sonnet 4.6, and Haiku models through Claude Haiku 4.5. Tool use differs: return the thinking block with the corresponding tool results, and it stays in the input until the next user turn.